**Can developers reach Claude in Amazon Bedrock through our corporate login?**

*Everyone on my team signs in through the company identity provider. Can that login get us access to Claude on `bedrock-mantle`, and how long would a session last?*

Yes, IAM assumed roles are the path for identity-federated access to Claude in Amazon Bedrock. A session lasts 12 hours at most.

Once an administrator has configured the role, the developer's flow has three steps. First, authenticate with the corporate identity provider. Next, assume the IAM role, at which point AWS STS issues temporary credentials. Finally, sign your API requests with those credentials. This path is one of three, alongside the recommended Bedrock service role and the least preferred option, bearer tokens.